**What problem in classrooms was Rising Academies responding to when it made a Claude-based tutor?**

Gaps in foundational skills that grow over time. From its work with schools across Africa, Rising Academies recognized that in most educationally disadvantaged regions, many learners move through the curriculum without mastering critical skills, and the resulting knowledge gaps compound. Owen Henkel, Product Manager at Rising Academies, tied this to class size in Anthropic's case study: "When students learn in large classes, they often receive minimal individual attention." He said learners then meet increasingly complex material before mastering fundamentals, "like attempting college chemistry without the necessary background knowledge."